**Q: Task completion latency for a commerce agent: what goes into it, and what can I tune?**

Anthropic's September 2026 guide to commerce agents defines task completion latency as the sum, over model turns, of time to last token plus tool processing. Three levers follow from that definition:

- **Fewer turns:** load likely context up front, increase model intelligence, and call independent tools in parallel.
- **Faster tools:** optimize the tool's backend and dispatch tools eagerly as their arguments complete.
- **Faster tokens:** choose the model and its configuration by sweeping your eval suite.

The guide cautions that these levers sometimes compete. The target to minimize is the total, not any single lever.